Unused tool definitions in a Claude API request were an expense and not a correctness problem at the scale Anthropic tested. On an earlier Claude model, a triage agent given as many as 502 tools picked no wrong tool, and its accuracy was comparable whether definitions were all loaded or deferred. The bill differed: a fully loaded catalog pushed the run from $0.55 up to $1.02, tracking the schema tokens on each request. The setup that stayed near $0.56 marked the extra tools `defer_loading` behind tool search.